**Decision Guide: Linking Claude Billing in Kilo by Anaconda**

Kilo by Anaconda, listed on the Claude marketplace as an "Agentic Engineering Platform" powered by Claude, is an AI coding agent for planning, writing, debugging and reviewing code. It supports linked billing, a beta feature under which Anthropic bills an organization for the Claude usage that takes place in Kilo. These questions help an engineering team work out what linking would mean.

**1. Who bills the Claude Platform organization?** Linking is offered when Anthropic bills the Claude Platform organization directly. An organization that meets this condition can link itself in Kilo by Anaconda.

**2. How will the Claude usage be paid for?** After linking, the bill for Claude usage in Kilo comes from Anthropic. Two routes are open: using an existing Anthropic commitment, or paying as you go.

**3. Does the plan depend on credits?** Some credits can't be used with linked billing, so a team should not assume that every credit it holds will apply.

**4. Is there a Kilo subscription?** Linked billing covers Claude usage. Any subscription that Kilo by Anaconda charges is billed separately.

**5. How will spending be followed?** Under audit and cost control, the product's listing says that spend can be tracked by team. The same entry says users can see what the agent changed and why it made those changes.